**We have a Bedrock workload on Claude Sonnet 4.5 and another service on Sonnet 4.6. Can both get adaptive thinking?**

Just the Sonnet 4.6 one. Claude Sonnet 4.6 (`claude-sonnet-4-6`) supports adaptive thinking, `thinking: {"type": "adaptive"}`, in which Claude determines when and how much to think. It also supports legacy manual extended thinking, `thinking: {"type": "enabled", "budget_tokens": N}`, in which N is a target number of thinking tokens.

Claude Sonnet 4.5 offers only the manual form. That model is retired everywhere except Amazon Bedrock (`bedrock-runtime`).

Neither model thinks by default. A request that omits `thinking` gets no thinking from Claude Sonnet 4.6 or Claude Sonnet 4.5, so each service has to set the parameter itself, using a type that its model supports.